**So testing isn't mandatory in web-artifacts-builder? And if Claude does test, what with?**

Right, testing is not required. The web-artifacts-builder skill in Anthropic's anthropics/skills repository, which builds complex claude.ai HTML artifacts, calls its fifth step "a completely optional step" and says to perform it only if necessary or requested. When Claude does test or visualize an artifact, the skill directs it to whatever tools are available. Those include other Skills, meaning other folders of instructions, scripts and resources that Claude can load, and built-in tools like Playwright or Puppeteer. The skill's workflow scripts cover initialization and bundling, and neither is assigned to testing.